The bootstrap endpoint response can carry the OpenTelemetry collector settings for a direct-provider deployment of Claude for M365, the Excel, PowerPoint, Word, and Outlook add-ins that authenticate against Amazon Bedrock, Google Cloud Vertex AI, Microsoft Foundry, or a gateway. Include the keys in the JSON body the endpoint returns, where they override the matching manifest parameters:

```json
{
  "otlp_endpoint": "https://otel-collector.example.com",
  "otlp_headers": "Authorization=Bearer <token>"
}
```